A skill that works fully in Claude Code may lose part of its behavior when it is used in claude.ai chat or through the API. The cause can lie in the skill's body, the Markdown content of `SKILL.md`, when that content depends on features that only Claude Code provides. Those features don't function in either of the two other environments, so a skill meant for them shouldn't depend on any. Dynamic context injection is an example of such a Claude Code-only body feature.